# How to Produce and Use the `/ramp --card` Reference Card

This guide is for students using the legal-clinic plugin from Anthropic's claude-for-legal repository, whose `/ramp` skill onboards new law clinic students each semester.

**1. Note where the walkthrough leaves off.** The closing message of `/ramp` recaps what the student has done: run an intake, drafted a document and built a research roadmap. It says the first real case will feel similar, "except the client is real and the professor is reading your work." It then points to the one-page reference card, `/ramp --card`.

**2. Run the command.** With the plugin prefix, it looks like this:

```
/legal-clinic:ramp --card
```

**3. Read the four parts of the card.**
- A condensed version of the commands table from Part 2 of the walkthrough.
- What Claude can help with and what it can't.
- The verification habits from Part 4.
- Who to ask when stuck, which is the professor's name taken from CLAUDE.md, the clinic's configuration file.

**4. Print it.** The card is printable, fits on one page and is meant to be handed out on day one.

**5. Apply its limits while working.** On the question of what Claude can do, the card gives three answers: starting points yes, final work product no, authoritative citations no. The citation limit matches one of the habits printed on the same page. Every citation must be verified before it goes into anything, because `/research-start`, the command that produces a roadmap of statutes, case law areas and search terms, "gives leads, not authorities."